**A Notion token that passes REST calls but fails over MCP**

Direct calls to Notion's REST API succeed with a token, yet an agent in Claude Managed Agents cannot authenticate to Notion's MCP (Model Context Protocol) server with the same token stored in its vault. Look at how the token begins. The two endpoints use different auth systems, and hosted MCP servers typically want an OAuth bearer token. If the stored value is a Notion `ntn_` integration token, it is the wrong kind of credential for that server.